**Who triggers an outbound message in a Claude Code channel?**

Messages leaving the example `webhook.ts` channel server come from two different parts of the system. When Claude answers a chat message, Claude is the caller, and the code that runs is the `reply` tool handler. When a permission dialog opens, Claude Code sends the notification rather than Claude, and the code that runs is the handler registered with `PermissionRequestSchema`. Channels, which are MCP servers bridging external systems and a Claude Code session, are in research preview and need explicit enabling in Team and Enterprise organizations. The TypeScript schema for the second path is:

```ts
const PermissionRequestSchema = z.object({
  method: z.literal('notifications/claude/channel/permission_request'),
  params: z.object({
    request_id: z.string(),
    tool_name: z.string(),
    description: z.string(),
    input_preview: z.string(),
  }),
})
```